**The prefix of an MCP `_meta` key**

The prefix is the optional first segment of a key in `_meta`, the metadata field of the Model Context Protocol (MCP) 2026-07-28; the second segment is the name. If a prefix is specified, it MUST be a series of labels separated by dots (`.`) and followed by a slash (`/`). Each label MUST start with a letter and end with a letter or digit, and its interior characters may be letters, digits or hyphens (`-`). Implementations SHOULD write the prefix in reverse DNS notation:

```text
com.example/    recommended
example.com/    not the recommended order
```